An A/B testing framework behind a recipe-scaling assistant assigns a variant per request. One variant turns second-model consultations off, another picks a different consulting model, and a third changes that tool's cache setting. A single chat can therefore flip variants between turns.

For the Claude API advisor tool (beta `advisor-tool-2026-03-01`), all three are edits to `tools` that invalidate the thinking blocks already in the history: removing the tool, changing its `model`, and changing its `caching`. Where the history-editing check is enforced (every account on Claude Opus 5.6, Claude Sonnet 5.6, Claude Fable 5.2 and Claude Mythos 5.2), such a request returns a 400 unless `thinking.block_binding.prefix_mismatch_behavior` is `"drop_block"` (beta `thinking-binding-controls-2026-08-01`) on it and every later request.

The framework should assign variants per conversation: set `caching` once, and change or remove the advisor only when a new conversation begins.